# Troubleshooting the Claude Cookbook contextual retrieval pipeline

These entries apply to the Python code in the Claude Cookbook guide on contextual retrieval (September 13, 2024): the `ContextualVectorDB` class, which embeds chunks together with Claude-written context, and the Elasticsearch-backed BM25 keyword search.

**`ValueError: Vector database file not found.`** You called `load_db` before a saved database existed. `save_db` is what writes the embeddings, metadata and JSON-encoded query cache to a pickle file. Create the database with `load_data`:

```python
contextual_db = ContextualVectorDB("my_contextual_db")
contextual_db.load_data(transformed_dataset, parallel_threads=5)
```

**`ValueError: No data loaded in the vector database.`** `search` found no embeddings to compare. It embeds the query with `voyage-2`, scores chunks with `np.dot(self.embeddings, query_embedding)` and selects `np.argsort(similarities)[::-1][:k]`, so data must be loaded first. Once it is, you receive up to `k` hits (20 by default), each with metadata and a similarity value.

**A repeated query makes no new embedding call.** This is intended: `search` reuses the vector held in `query_cache`.

**Ingestion is slow, or you fear rate limits.** Raise `parallel_threads` for speed, or lower it if the API rate limit is a concern.

**The BM25 code cannot reach Elasticsearch.** A local instance is required. The following command starts one with security disabled, as a local setup:

```bash
docker run -d --name elasticsearch -p 9200:9200 -p 9300:9300 \
  -e "discovery.type=single-node" \
  -e "xpack.security.enabled=false" \
  elasticsearch:9.2.0
```

See whether it is running with `docker ps | grep elasticsearch`, and inspect `docker logs elasticsearch` for errors.

**Port 9200 is in use.** Run `docker stop elasticsearch && docker rm elasticsearch`.